A new administrator at an architecture studio pulls up the Claude Tag configuration of one Slack workspace and finds several values empty. He worries that something was lost. The response came from Get Slack Workspace, a beta organization endpoint of the Claude API that returns one Slack workspace and its settings:

```
GET /v1/organizations/claude_tag/slack_workspaces/{id}
```

By default, `settings` holds what the workspace itself stores. A setting that is null there is not set on the workspace and is inherited, so the nulls he sees mean that the workspace has no value of its own for those settings. This default view suits the question of what has been set on this particular workspace. To see what applies once the organization's Slack defaults are taken into account, he would pass `include_inherited=true`.